Hoping to double capacity, a C# developer on a mobile trivia game splits question-generation calls in half: some with the inference location set to `"us"`, the rest set to `"global"`. The 429 errors continue at the same total volume as before.

Claude API rate limits are shared across all values of the `inference_geo` parameter. Requests with these two settings draw from one rate limit pool:

```text
inference_geo: "us"
inference_geo: "global"
```

Splitting traffic between them adds no requests or tokens per minute, so the game's throttle should count both kinds of request against a single allowance. The parameter is named `InferenceGeo` in the C# and Go SDKs and `inferenceGeo` in the Java and PHP SDKs, and the shared pool applies under every spelling.